The skill, the eval and the results should have a named owner when an investment firm puts Claude to work on a process. At the same point, Claude is given access to whichever systems that process touches. These two actions form the fourth of five starting steps recommended in "The AI investment firm," a guide published by Anthropic.